A team building an invoice-extraction service copies its production request, sets the output budget to zero so the prompt gets loaded ahead of traffic, and receives an `invalid_request_error`. The copied request still asks for JSON in a fixed format and streams its response.

Setting `max_tokens: 0` is how the Claude Messages API pre-warms the prompt cache: the prompt is read and cached at its `cache_control` breakpoint, and nothing is generated. The API rejects such a request when it includes a setting that implies output, since a zero-token budget can't produce any. These settings trigger the error:

- `stream: true`
- extended thinking (`thinking.type: "enabled"`)
- structured outputs (`output_config.format`)
- `tool_choice` of `{"type": "tool", ...}` or `{"type": "any"}`

The invoice team's request hits two of the four, streaming and `output_config.format`. A `max_tokens: 0` request is accepted only when none of the listed settings is present.